Searching the GrowthBook documentation from an AI assistant is handled by a tool named `search_growthbook_docs`. Defaults have three tools of their own: `get_defaults` to fetch them, `set_user_defaults` to set user defaults, and `clear_user_defaults` to clear user defaults. All four come with the GrowthBook MCP Server, the Claude marketplace plugin for the open source GrowthBook feature flagging and experimentation platform.